The clinical-trial-forecast workflow, from the anthropics/life-sciences repository, runs simulation jobs in the background and stops them when it finishes. If a Claude Science session ends early, however, a job can keep running. The skill's README gives one command to find such a job and another to end it:

```
ps axww | grep "bg.py _run"
kill -- -PID
```

PID stands for the job's process ID. The `kill` command in this form also stops the simulation that the job started.